"Give wind speed in knots, then measure again," says the owner of a Claude-powered weather-briefing app for sailors. The instruction is specific, and no investigation is needed to decide what to try.

An eval hill-climbing round normally spawns an analyzer subagent to read train-split transcripts and propose a change. That step is skipped when the next change is already clear, which happens in two cases: the user named a specific fix, or the last round's result points straight at one. The session then writes `vN/change.md`, the round's record of the change and its reasoning, directly and moves on to apply, run and record. A fix that the user requested by name gets its round even when its effect may be small. If it is expected to land inside the noise floor, the round's status message says so.